Installs of Claude Code on Bedrock, Vertex or Foundry, and installs with telemetry disabled, were brought in line with other installs in version 2.1.274. By default they now use the v2 MCP (Model Context Protocol) client and MCP 2026-07-28 negotiation with direct HTTP servers. Someone who wants out of that default sets `MCP_SDK_GENERATION=v1` or `MCP_PROTOCOL_NEGOTIATION=legacy`, for example:

```bash
export MCP_PROTOCOL_NEGOTIATION=legacy
```